**root-cause-capa, Step 2: the four pattern checks**

Step 2 of root-cause-capa, a skill in Anthropic's Claude for Manufacturing plugin, runs four computed checks:

- statistical process control (SPC) drift on the relevant characteristic, across this run and earlier ones, against computed control limits and run rules;
- clustering by material lot, shift, operator, machine and tool change, each against its base rate;
- correlation with a maintenance event, only if Step 1's time alignment verified;
- recurrence, carried forward from the search made when the nonconformance report (NCR) was created.

Checks that came back clean are reported separately from checks that could not run, because those are different states.